**Q: My understanding is that skill-creator's Post-hoc Analyzer is the agent that decides which of two skills wins. Is that correct?**

No. In the skill-creator plugin from Anthropic's `anthropics/claude-plugins-official` repository, the winner is chosen by a different agent, the blind comparator. The Post-hoc Analyzer starts only after the blind comparator has determined a winner.

The analyzer then unblinds the result by examining both skills and both execution transcripts, meaning the records of the run that produced the winning output and the run that produced the losing output. Its goal is to extract actionable insights on two questions: what made the winner better, and how the loser can be improved.